Costly mistakes call for a longer streak of consecutive passes before you change your practice based on a benchmark item. You find the right threshold by taking your most important candidate rule and challenging it: what harm comes from acting too soon? Patient-protecting checks and regulator-required checks remain in place. This pushback step comes from lesson 39 of Claude Academy's beta course AI Fluency for Scientists.